**Where an MCP sampling answer comes from**

An entry with `role`, `content`, `model` and `stopReason` in a Model Context Protocol (MCP) client's `InputResponses` map is the answer to a sampling request:

```json
"capital_of_france": {
  "role": "assistant",
  "content": {
    "type": "text",
    "text": "The capital of France is Paris."
  },
  "model": "claude-3-sonnet-20240307",
  "stopReason": "endTurn"
}
```

The server asked for it under the same key in `inputRequests`, passing params such as `messages`, `systemPrompt`, `maxTokens` and `modelPreferences`, which holds `hints`, `intelligencePriority` and `speedPriority`. In the 2026-07-28 Multi Round-Trip Requests (MRTR) pattern, that entry uses `"method": "sampling/createMessage"`.